**`sessionRetentionHold` (deprecated)**

`sessionRetentionHold` is a deprecated key of Claude Desktop on third-party (3P) that kept covered users' idle sessions from deletion. The app stopped reading it at 12:00 PM Pacific Time on December 17, 2026, and deletes those users' idle sessions under the periods set for them. Deleted sessions can't be recovered. To replace it, change `chatSessionRetentionDays`, `taskSessionRetentionDays`, and `codeSessionRetentionDays` for the same users. On a Claude apps gateway, and for devices before Claude Desktop 19.28495.0, use `coworkSessionRetentionDays`, the earlier name of `taskSessionRetentionDays`. Remove `sessionRetentionHold` once the change has reached the devices of every covered user.